**Why a deferred tool is absent from the prefix**

The system-prompt prefix that the Claude API builds contains no tool marked `defer_loading: true`. Such a tool gets to Claude later and in a different place: within the conversation itself, once tool search (Claude 4.5 and later models) has discovered it. The API adds a pointer there and expands it into the complete definition automatically, on the condition that the request's `tools` parameter supplies all matching definitions. That pointer is the `tool_reference` block, for example `{"type": "tool_reference", "tool_name": "get_weather"}`.